**A token request showed up with no `resource` anywhere. I figured that's an automatic rejection?**

It isn't. In Enterprise Managed Auth (Claude Team and Enterprise plans), a request with neither a `resource` parameter nor a `resource` claim in the identity assertion, the signed JWT Claude presents, passes the Resource check. It still has to pass the other nine validation checks.

When either one is present, it limits which MCP server the access token covers. If the request has the `resource` parameter, your authorization server issues the token only for the server that parameter names. With no parameter, it issues the token for a server named in the `resource` claim.